**Q: Drive integration got switched off. Which compliance event, and can I tell which folder it was?**

Look for `claude_gdrive_integration_deleted` in the results of `GET /v1/compliance/activities`, the activity feed of the Claude Compliance API. Despite "deleted" in the name, what it records is that a Google Drive integration was disabled for the organization. The activity includes `integration_id`, which identifies the integration, and it can include `folder_id`, the identifier of the Google Drive folder the integration was connected to. That folder field is filled in only when the folder is known, so it may be null or absent. If it is missing, `integration_id` is still there because it is required, and the `actor` field tells you who disabled the integration.